The Pipe17 connector, which links Claude to the Pipe17 order management system, lists tools for products, inventory, customers and configuration. Its page in the Claude marketplace includes the following names among them:

```
get-product
get-products
get-product-variants
get-inventory
get-location
get-customer
get-customers
get-exception
get-automation
get-integration
get-schema-mappings
get-schema-mapping-context
```

They appear in the same tool list as the connector's order and fulfillment tools.